**When people need to see the work**

"How did it get that number?" and "What is the agent doing right now?" are two questions an app built on the Claude API may be unable to answer out of the box, because the text of Claude's reasoning is omitted by default. The first question comes from anyone who wants to follow the path to an answer. The second comes from users waiting on a long agent task without any clue to its state. Each is a reason to adjust thinking, the feature behind Claude's pre-answer reasoning.